**Reading a 403 from Create RBAC Group**

An HTTP 403 response to `POST /v1/organizations/rbac_groups` on the Claude API may carry a specific code in its body, at the path `error.details.error_code`. For this Create RBAC Group call, the specific code paired with status 403 is `sandbox_egress_restricted`. Error handling should cover more than that one code, since the general HTTP errors of the Claude API can occur here too. The RBAC Groups API serves Claude Enterprise organizations only.